The gcloud CLI has to be installed for local development against Claude Models on Google Cloud (Anthropic managed). Use it to grant your own Google account the calling role:

```bash
gcloud projects add-iam-policy-binding my-project-id \
  --member="user:you@example.com" \
  --role="roles/claude.user"
```

Substitute your project ID and your Google account's email address. The command requires permission to change the project's IAM policy. Running `gcloud config get-value project` shows the project that gcloud is using.